"Investment Thesis & Risks" is Section 1 of the Word report in Phase B of Task 5 (Report Assembly) of Anthropic's initiating-coverage skill, set as a level 1 heading. Claude extracts the Risk Assessment from the Task 1 research markdown, removes markdown marks such as `##` and `**`, and adds the paragraphs to the document. It then adds a level 2 heading, "Investment Thesis", and writes 800-1,200 words of new content based on all the analysis.